Referrals coming back to the owner, and avoiding a public review that complains nobody replied, are the two reasons given for answering inquiries a business cannot serve. "Thirty seconds of honesty in a small market is worth more than the inquiry was," the guidance argues. So a request for the wrong service, from outside the area, below the size floor, or for work the owner doesn't do gets a plain "not a fit" and, where possible, another name. This is the Out of scope bucket of the speed-to-lead skill in Anthropic's Small Business plugin.